An application that asks Claude to analyze an online article receives the retrieved content back in the API response itself. Meanwhile, the company that publishes the article might hold on to details of the request, including the URL that was fetched and request metadata, and the rules for that retention are the publisher's own. Content returning to the caller and request data possibly staying with publishers are both part of the data handling terms for `/v1/messages` with the `web_fetch` tool.